**Fresh search results, thinking blocks and a rejected Claude request**

Halfway through a session, a support agent overwrites the retrieved documents in its cached prompt, resends the history including Claude's thinking blocks, and receives a 400 error from the Messages API. The combination of edited earlier content and returned thinking blocks is what can cause the rejection. The remedy is to add the new documents or other changes as a new message and leave the previous content unedited. This restriction on updating a prompt caching segment during a conversation applies to Claude models with preserved thinking.